When even the Scale tier's Message Batches API limits are too low for a batch workload, the next step depends on the platform. Customers of Claude Models on Google Cloud (Anthropic managed) or Claude Platform on AWS should look for **Request higher limits** and use it if they see it. Other organizations contact sales. Both paths begin at `platform.claude.com/spending/rate-limits`, the Claude Console's Rate limits page, and limits beyond Scale fall under the Custom tier.